No masking is applied when the Claude Compliance API returns the conversation from a session that ran on a Claude Enterprise user's machine. Prompts, assistant text, tool calls and the text parts of tool results come back as they were sent, shortened only by size truncation, which means any URL, credential or personal data inside them remains readable. Handle the output as sensitive. This transcript is reconstructed from captured Claude API calls and served by `GET /v1/compliance/apps/sessions/local/{session_id}/messages`.